A subtitle translation tool in Java offers users a quality slider and, separately, a switch that turns the model's reasoning off. On Claude Opus 5, most combinations work, but the top two slider positions fail with a 400 whenever the switch is off.

The slider maps to effort, set through `OutputConfig`, and the switch sends `ThinkingConfigDisabled`, the Claude Java SDK type that turns thinking off. Claude Opus 5 accepts `ThinkingConfigDisabled` only at effort `HIGH` or lower. Pairing it with `XHIGH` or `MAX` returns a 400.

The developer has two options. When thinking is off, the tool caps the slider at `OutputConfig.Effort.HIGH`. When a user wants `XHIGH` or `MAX`, it leaves thinking on by omitting `.thinking(...)`, which on Claude Opus 5 runs adaptive thinking, where Claude decides how much to think:

```java
.outputConfig(OutputConfig.builder()
    .effort(OutputConfig.Effort.MAX)
    .build())
```